**How to add the clinical trial protocol skill for a Team or Enterprise organization**

These steps are for an organization owner on a Claude Team or Enterprise plan who wants to add the Clinical Trial Protocol Draft Generation skill in Claude.ai. The skill produces an initial draft of a phase 2 or 3 trial protocol, and it is distributed as a ZIP file that the owner uploads.

1. **Get the file.** Download the ZIP file for `clinical-trial-protocol-skill`. Individual Claude users start from the same download.
2. **Read and adapt it.** This is a sample skill, intended as a base that you customize for your own use cases. Read its README.md before anyone uses it, go through the whole skill thoroughly, and make the edits and adjustments that your organization's workflows call for. This review comes before the upload.
3. **Check two switches.** Open Organization settings, type "Skills" into the search, and click the first result. Confirm that the switch for skills is on and that the switch for code execution is on. Both are needed, so look at each one.
4. **Upload.** Open your organization's skills and plugins, select the add button at the top, and upload the skill zip file.

Steps 3 and 4 happen in two different places. The switches are found through the search in Organization settings, while the add button sits at the top of the organization's skills and plugins.